**An invalid `attributionProject` value in Claude Code settings**

`attributionProject` names the claude.ai Project for Claude Code usage reports and can be set in user, project, local or managed settings (v2.1.305 or later). Only the highest-precedence file that sets the key counts. When that file's value isn't a valid Project ID, Claude Code does not try the lower-precedence files. It moves directly to the organization default defined in `attributionProjectPolicy`.